Suppose two coworkers want to try the greeting skill you packaged as a Claude Code plugin, and setting up a marketplace seems like too much for two people. You can skip publishing entirely. Hand them the plugin's folder, or compress that folder into a `.zip` file and send the archive. This is the direct route for sharing a plugin, meant for a few people. The alternatives, your own marketplace and Anthropic's directory, serve cases where you want a listing.